# How to connect Claude Code over TLS with a client certificate

Mutual TLS (mTLS) means the client presents a certificate as well as the server. Claude Code takes its mTLS credentials and related connection options from environment variables.

**1. Point to the certificate and key.** `CLAUDE_CODE_CLIENT_CERT` holds the path to the client certificate file, and `CLAUDE_CODE_CLIENT_KEY` holds the path to the client private key file. Add the optional `CLAUDE_CODE_CLIENT_KEY_PASSPHRASE` when the key is encrypted.

```bash
export CLAUDE_CODE_CLIENT_CERT="/home/you/certs/client.crt"
export CLAUDE_CODE_CLIENT_KEY="/home/you/certs/client.key"
export CLAUDE_CODE_CLIENT_KEY_PASSPHRASE="your-passphrase"
claude
```

**2. Check which CA sources are used.** `CLAUDE_CODE_CERT_STORE` is a comma-separated list of CA certificate sources, and its default is `bundled,system`. The `bundled` source is the Mozilla CA set that ships with Claude Code. The `system` source is the operating system trust store, and only runtimes that have `tls.getCACertificates` read it: the native binary, or Node 22.15 or later for an npm install. An npm install on an older Node release does not read the system store even when `system` is listed.

**3. Adjust header refresh if you use `customHeadersHelper`.** Claude Code refreshes the headers from that helper on an interval given in milliseconds by `CLAUDE_CODE_CUSTOM_HEADERS_HELPER_TTL_MS`. The default is `300000`, which is five minutes, and the variable requires Claude Code v2.1.341 or later.

**4. Use the current timeout variables.** `CLAUDE_CODE_CONNECT_TIMEOUT_MS` once set a separate timeout for the connect, TLS, and response-header phase of a streaming API request. It was removed in v2.1.186 and is now a no-op. Set `API_TIMEOUT_MS` in its place, and look to `CLAUDE_STREAM_FIRST_BYTE_TIMEOUT_MS` for the response-header phase of a streaming request.

```bash
export API_TIMEOUT_MS="1200000"
```